**Workspace Rate Limits in the Claude API: Endpoints and Types**

The Claude API's beta organization endpoints include two operations for the rate limits attached to a workspace. One reads them and the other changes them. Both paths sit under `/v1/organizations/workspaces/` and identify the workspace through the `{workspace_id}` path segment.

The read operation is List Workspace Rate Limits, which lists a workspace's rate limits:

```
GET /v1/organizations/workspaces/{workspace_id}/rate_limits
```

The write operation is Set Workspace Rate Limits. It sets or clears rate-limit overrides for one rate-limit group in a workspace, and its path adds a second segment, `{rate_limit_id}`:

```
POST /v1/organizations/workspaces/{workspace_id}/rate_limits/{rate_limit_id}
```

The two endpoints differ in scope as well as in method. The `GET` call addresses the workspace's rate limits as a collection, while the `POST` call acts on a single rate-limit group. That same `POST` endpoint handles both putting an override in place and removing one.

Three named definitions accompany these endpoints in the beta reference. `BetaWorkspaceRateLimitType` is the rate limiter type, and it takes one of nine possible values. Among them are `"fast_itpmca"`, `"fast_otpm"` and `"input_tokens_per_minute"`. The other two definitions are objects: `BetaWorkspaceRateLimitValue` and `BetaWorkspaceRateLimitUpdateValue`. Each of the three names carries the `Beta` prefix, matching the beta status of the organization endpoints that they belong to.